Tomás runs IT for a property management firm and is reviewing a tool server that a contractor delivered. One tool deletes old maintenance tickets, and another only adds notes. Neither says whether it can destroy anything, and he wonders how that silence is read.

The relevant setting is `destructiveHint`, one of the MCP tool annotations that help clients understand tool behavior. The best practices reference in the mcp-builder skill (anthropics/skills repository) describes it as a boolean meaning "Tool may perform destructive updates". It defaults to true.

With nothing set, both tools therefore carry the value true. That fits the deleting tool, while the note-adding tool would need `destructiveHint` set to false to say otherwise. Tomás should also remember that the value is only a hint. Annotations are not security guarantees, and clients should not base security-critical decisions solely on them.